**Q: I subscribe to events from an MCP server in my Claude Code session in VS Code. I remember subscriptions dying after half an hour. Do I still need to plan around that limit?**

Not in VS Code. Claude Code 2.1.352 (December 17, 2026) changed subscriptions to events from MCP servers so that they no longer end after 30 minutes in three kinds of session: Remote Control, VS Code and Claude Desktop.

The feature itself was new at the time. Subscribing to events from MCP servers arrived in Claude Code 2.1.349 (December 16, 2026) as an opt-in beta on the Pro, Max and Ultra plans. If your subscriptions in VS Code still stop at 30 minutes, check your version with `claude --version`.